In a Claude Code cloud session, Ingrid has Claude delegate a dependency audit to a helper agent. The helper starts a scan through a claude.ai connector, but the scan's output later turns up in her main conversation, and she wants to know why.

The helper is a subagent, and its call became an MCP task, a long job that a Model Context Protocol (MCP) server runs itself. In cloud sessions and chats that have MCP tasks, a subagent's call can become one if the main conversation started that subagent and it isn't a fork.

Duration decides who receives the output. A task that ends within two minutes delivers its result to the subagent. For a longer task, such as Ingrid's scan, the result goes to the main conversation. If it hasn't arrived, she sends a message so Claude Code checks the task again.